**Our gateway strips headers and body fields it doesn't recognize. Does that matter for the Claude Office add-ins?**

It does, because the version value that the add-in sends has to reach the upstream provider. Where that value travels depends on the `gateway_api_format` set in the Claude for M365 add-in manifest.

With the `anthropic` format, it's a request header named `anthropic-version`, and your LLM gateway must forward that header upstream.

With the `bedrock` and `vertex` formats, the SDK places it in the request body instead, as a field named `anthropic_version` with an underscore. The gateway must preserve the field there.

Failing to forward the header or to preserve the body field may reduce functionality, or it may prevent the add-in from working.